# Worked example: tracing a departing teammate in the Compliance API

An administrator wants to see what was logged around a teammate's last week. The endpoint is `GET /v1/compliance/activities`, which filters by type with `activity_types[]` and by actor with `actor_ids[]`.

**First query: was access taken away?** The administrator filters by type alone and looks for the teammate in the results.

```http
GET /v1/compliance/activities?activity_types[]=scim_user_deleted&activity_types[]=platform_workspace_member_removed
```

`scim_user_deleted` shows that a SCIM user was deleted; earlier provisioning would appear as `scim_user_created` and `scim_user_updated`. `platform_workspace_member_removed` shows removal from a workspace, the counterpart of `platform_workspace_member_added` and `platform_workspace_member_updated`. Looking at membership leaves a trace too, as `platform_workspace_member_viewed` for a member and `platform_workspace_members_listed` for the list.

**Second query: how did the teammate sign in and out?** `actor_ids[]` currently supports only `user_...` IDs, which `GET /v1/compliance/organizations/{org_uuid}/users` enumerates. With that ID set, the administrator asks for `sso_login_initiated`, `sso_login_succeeded`, `sso_login_failed` and `sso_second_factor_magic_link`, plus `social_login_succeeded` for Google, Apple or Microsoft sign-ins. Sessions ending show as `user_logged_out`, for one session or all, or `session_revoked`, when the user revoked a particular one.

**Third query: which verification methods changed?** Trusted devices can confirm a user's identity for sensitive actions. The administrator matches `trusted_device_enrolled` entries against `trusted_device_revoked` entries. A `trusted_device_credential_rotated` entry means that the device's identity-verification credential was rotated to a new key. `two_step_verification_method_added` and `two_step_verification_method_removed` get the same comparison.

For every query, the administrator pages until `has_more` is `false`.